Each night, an agent built on the Claude API picks up the job of rewriting a board-game publisher's rule translations, and each night it spends its opening stretch rereading files to work out what it finished yesterday.

For agents that span multiple sessions, the remedy lies in the state artifacts, the records of the work that carry over from one session to the next. They should be designed so that context recovery is fast when a new session starts. For this publisher, that could be a short record of completed games, open terminology questions and the next file to tackle.

The memory tool's multisession pattern walks through a concrete approach to this design, and Anthropic's engineering article "Effective harnesses for long-running agents" covers related ground.